**Q: I never configured anything about compaction. What decides when my `claude -p` or Agent SDK session compacts, and is it one fixed number?**

There is no single fixed number. The point at which a session compacts is governed by the auto-compact window. When you haven't set one, both `claude -p` runs (Claude Code's non-interactive mode) and Agent SDK sessions use the window called `auto`. Anthropic tunes the size of `auto` per model, so the size that applies depends on which model the session uses.

This default holds only while you have no auto-compact window of your own. If you want to opt out of `auto`, set the auto-compact window in your Claude Code settings.